Each roster agent's `allowed_domains` should be chosen as a subset of the coordinator's allow-list when setting up `web_search` and `web_fetch` for a Claude Managed Agents multiagent team (beta). Roster agents are the ones a coordinator delegates to, and their effective allow-list is the intersection of the layered lists. A domain that only the roster agent lists drops out of that intersection. If the lists are fully disjoint, the tool remains present and every call fails with `url_not_allowed`.